An Android developer who needs the Zoom Video SDK credential pair goes to Zoom Marketplace -> Video SDK app -> App Credentials. The key from that pair is stored in the environment variable `ZOOM_VIDEO_SDK_KEY`. The partner-built Zoom plugin for Claude, kept in Anthropic's knowledge-work-plugins repository, marks this variable as required in the Android reference of its video-sdk skill.